The degree of freedom in an Agent Skill is the level of specificity of its instructions to Claude, and it should match two properties of the task: fragility and variability. Low freedom suits operations that are fragile and error-prone. Medium freedom suits work where a preferred pattern exists and some variation is acceptable. High freedom suits tasks for which multiple approaches are valid. A database migration, a generated report and a code review are the respective examples.